**A SaaS startup's Lindy agent for lead outreach**

A Claude-powered Lindy agent was used by one SaaS startup to identify leads and personalize initial outreach, according to Anthropic's case study of Lindy, an AI agent automation platform. The agent booked 40+ meetings monthly. This freed the startup's sales team to concentrate on high-value conversations and strategic account development. The case study gives it as an example of Lindy's go-to-market workflows.